# How to plan a Warp-style self-improving agent before building it

Warp's self-improving agents on the Claude Platform pair a base skill, which is a file of task instructions, with an improver skill that runs on a schedule and proposes small edits to the base. Three pieces of the Warp team's guidance help when planning such a system.

**Step 1: Confirm that what will improve is a skill and not memory.** The Warp team cautions against confusing the two. A skill records "how to do X": it is procedural, stable, independent of any particular run, and changed on purpose. Memory is written automatically by the agent at inference time and never stops changing.

**Step 2: Decide how many improver loops to run.** The team recommends neither a single loop for everything nor a separate design for every agent. Its middle course is a templated base loop for the overlap across agents, with domain-specific weights layered on. When there are only a handful of improvers, each can own a loop. When there are a hundred, they should share.

**Step 3: If the domain is verifiable, build the verification harness first.** The Warp team puts the harness ahead of any tuning. Once it exists, let the agent tune against it in this order:

1. Generate a reference corpus.
2. Compare the agent's output to the reference.
3. Fix what the comparison shows.
4. Repeat.

This step applies only to verifiable domains. For other domains the team gives separate advice, built on deterministic evals against golden outputs and on feedback from domain experts.